Treating AI like a data analyst on your team is the approach Claude Academy's Claude 101 course suggests for people who aren't comfortable with data. You bring a question or an idea and ask for help understanding what a solution could look like. The course points to AI's strength at coding, which helps with jobs such as writing Excel formulas and reformatting messy data. Throughout the work, keep requesting clarifications and explanations so that you can follow the process and understand the final output.